**Briefing: Pattern 3 of the Zoom plugin's event guide**

*Where it lives.* The GitHub repository anthropics/knowledge-work-plugins contains a partner-built Zoom plugin for Claude. One of its guides, "Retrieve Meeting Details and Subscribe to Events", sets out several meanings of subscribing to Zoom events. The third is titled "REST API + Meeting SDK Events (Client-Side In-Meeting)" and uses the skill `zoom-rest-api` first and `zoom-meeting-sdk` second.

*Who it serves.* The guide names four situations for this pattern. A team may be building its own meeting UI that updates in real time. It may need to track participants during a meeting. Its users may join meetings from the team's web app. Or its interface may need live state such as who is speaking and whose video is on or off.

*How it runs.* A user starts the flow, which has three steps. First, `GET /meetings/{meetingId}` supplies the meeting number and password, and an SDK signature in the form of a JWT (JSON Web Token) is generated. Second, `ZoomMtg.init()` and `join()` bring the user into the meeting in the browser. Third, the app attaches handlers with `ZoomMtg.inMeetingServiceListener()`, and these hear only from that one meeting.

*What it listens to.* The guide's example subscribes to seven Meeting SDK events. Arrivals and departures come through `onUserJoin` and `onUserLeave`, the speaker through `onActiveSpeaker`, and status changes through `onMeetingStatus`. Chat messages arrive on `onReceiveChatMsg` and recording status on `onRecordingChange`. The last, `onUserUpdate`, reports audio/video state changes, which the example suggests showing as muted or video-off indicators.